`agent.subagent_stream` is the OpenTelemetry span that Claude for M365 records for a model call that a tool makes. Its parent is usually the `agent.tool_execution` span of the tool that made the request. For a PowerPoint slide worker, that parent is the `delegate_slides` span. A slide worker's own tool calls attach at the same place: each is a child of the `agent.tool_execution` span of its `delegate_slides` call.